The OAuth apps page in the Claude Console (platform.claude.com/customers/oauth-apps) is where a developer with the Admin role opens an app to view its sign-in connections, the lasting links to users' Claude accounts in the Sign in with Claude beta. On the app's **Overview** tab, **Linked customers** lists the active connections of every type. Sign-in connections carry the type `individual`, and their rows don't name the user.